**Claude Console account**

The Claude Console account is the account a person uses to access the Claude API. It differs from a Claude account, the term for an account on the free, Pro, Max, Team, or Enterprise plan. One person may have both kinds, even under an identical email address, but they operate independently, and it is the Console account that serves API access.